**One dashboard, two backends: direct Claude Messages API calls and Claude Managed Agents. Can a single thinking-titles component drive the progress display for both?**

Only for the Messages API half. Thinking titles, the beta status lines that stream while Claude reasons, are switched on through `thinking.display` (value `"titles"`, with the `thinking-display-titles-2026-12-01` beta on a streamed request). A Managed Agents agent has no `thinking` field at all, which leaves no display setting to change, so titles aren't available there.

Feed the Managed Agents side of the dashboard from session events, which are the way to follow an agent's progress. Your component therefore needs two inputs: titles for streamed Messages API requests and session events for agents.